**Letting an instructor open the session from the app**

Kwame freelances for a music school whose teachers want to begin their own Zoom lessons from the school's React Native app. He has to work out what the app must have in hand before a teacher taps the button.

The start config is the object passed to `startMeeting(config)` in the Zoom Meeting SDK React Native wrapper. The Zoom plugin, a partner-built Claude plugin in Anthropic's knowledge-work-plugins repository, lists its highlights in the Wrapper API Reference. `userName` and `zoomAccessToken` are required. Optional fields include `meetingNumber`, `vanityID` and `inviteContactId`.

With just the two required fields, the call is:

```ts
await startMeeting({ userName, zoomAccessToken });
```

Kwame makes sure that the app holds the teacher's name and a `zoomAccessToken` value before calling. He can add `meetingNumber` when he has one, since the reference marks it optional for starting.